# Worked example: matching analytics URLs to Anthropic Go SDK methods

A team is porting a script from raw HTTP requests to the Anthropic Go SDK (`anthropic-sdk-go`). The script sends five GET requests to beta organization analytics endpoints. For each path, the task is to find the method under `client.Beta.Organization.Analytics`, its params type and its return type.

**Path 1: /v1/organizations/analytics/users.** The method is `Users.List`. It takes `anthropic.BetaOrganizationAnalyticsUserListParams` and returns `*pagination.PageCursor[anthropic.BetaAnalyticsUserActivity]`.

**Path 2: /v1/organizations/analytics/user_usage_report.** Despite the similar start, this is not `Users.List`. It maps to `UserUsageReport.List`, whose params type is `anthropic.BetaOrganizationAnalyticsUserUsageReportListParams`. The item name reverses the word order: the result is `*pagination.ReportPageCursor[anthropic.BetaAnalyticsUsageUsersItem]`.

**Path 3: /v1/organizations/analytics/usage.** Here the team calls `Usage.List` with `anthropic.BetaOrganizationAnalyticsUsageListParams` and receives `*pagination.ReportPageCursor[anthropic.BetaAnalyticsUsageItem]`.

**Path 4: /v1/organizations/analytics/cost.** `Cost.List` handles it, accepting `anthropic.BetaOrganizationAnalyticsCostListParams` and producing `*pagination.ReportPageCursor[anthropic.BetaAnalyticsCostItem]`.

**Path 5: /v1/organizations/analytics/cost_report.** The suffix selects a different resource, `CostReport`. Its `List` method needs `anthropic.BetaOrganizationAnalyticsCostReportListParams` and gives back `*pagination.ReportPageCursor[anthropic.BetaAnalyticsCostReportTimeBucket]`.

The two cost calls look like this, where `client` is the SDK client, `ctx` is a `context.Context`, and `costParams` and `costReportQuery` hold the params types from paths 4 and 5:

```go
costs, err := client.Beta.Organization.Analytics.Cost.List(ctx, costParams)
if err != nil {
	return err
}
buckets, err := client.Beta.Organization.Analytics.CostReport.List(ctx, costReportQuery)
if err != nil {
	return err
}
```

In all five cases, the last path segment in snake_case becomes the resource name in PascalCase. Path 1 is the only one of the five that returns `PageCursor` rather than `ReportPageCursor`.